**Schema note: columns for storing Compliance API remote sessions**

These notes cover a table filled from `GET /v1/compliance/apps/sessions/remote` and the per-session `/messages` endpoint, which serve Claude Enterprise organizations (coverage of some products is in beta).

| Column | Storage rule |
| --- | --- |
| `id` | Primary key. Polling by `updated_at` repeats sessions across overlapping runs and within a run when a session is active, so overwrite with the latest entry. |
| message `id` | Unique key of the message table. Refetch a repeated session's transcript even if `updated_at` is unchanged. |
| `claude_project_id` | Fill from the list endpoint. The transcript response always carries `null`. |
| `product_surface` | Nullable free text. |
| `tags` | Object in the same format as a chat's `tags`. |

**Projects.** In the new projects experience, the project conversation and each thread run as one or more sessions with `product_surface` `claude_projects`, the project's ID, the project owner in `user`, and a `null` `agent_id`. Avoid constraining project rows to that surface: the `project_ids[]` filter also returns most sessions moved in from a classic project and can return scheduled task runs with their own session. Those keep their value, such as `cowork_remote`, or `null` for a Claude Code scheduled task run. A thread on a user's machine can also be returned as a local session, and no field exists to join the two. Other sessions that a project's session starts for a user aren't returned by the filter or counted in `chats_count`.

**Tags.** At eligible organizations, users can tag sessions they own outside a project, for example with a cost code. Treat `{}` as inconclusive: it can also appear for a session in a project, under a customer-managed encryption key, or in an ineligible organization. One session's unreadable tags fail the whole request with a 503, so retry with backoff.